A Claude Code turn normally stops after a streaming request and its retry both go unanswered, meaning the API sent no response headers before the first-byte deadline on either attempt. The turn then closes with `API Error: No response from API`. To have Claude Code keep sending the request instead of giving up there, set the environment variable `CLAUDE_CODE_RETRY_WATCHDOG`. The further attempts are still governed by a retry budget.